`BetaManagedAgentsMemoryStoreResource` is an object type in the Claude API's Managed Agents beta. It stands for a memory store attached to an agent session. The Update Session Resource endpoint lists it among its return types, next to the GitHub repository and file resource objects, although token rotation currently covers only `github_repository` resources.